A team that already holds a Compliance Access Key (`sk-ant-api01-...`) or a Console Admin API key (`sk-ant-admin01-...`) might expect it to be the credential for viewing a flagged message through the Compliance API. That operation works differently. No key is used for it, and the credential it calls for is an access token.